**TTFT and latency: same thing?**

They are related but not identical. TTFT stands for time to first token, and it measures how long a model takes to generate the first token of its response. A reference answer in the Claude Cookbook's retrieval augmented generation (RAG) guide, published July 2, 2024, describes TTFT as one component of a model's overall latency, so it is a part of the wider measure rather than another name for it. The same answer treats TTFT as important when evaluating model performance.

In the guide's recorded evaluation, Claude 3.5 Sonnet marked an answer correct because it captured this relationship: TTFT is a subset of overall latency that focuses on the first token.